`client.messages.parse`, from the Anthropic Python SDK, can generate an API-ready JSON body through structured outputs, the feature that makes Claude follow a schema sent with the request. A Pydantic class defines the body and goes in `output_format`. The class is shortened to one field here.

```python
from pydantic import BaseModel

client = Anthropic()


class APIResponse(BaseModel):
    status: str


response = client.messages.parse(
    model="claude-opus-5-6",
    max_tokens=1024,
    output_format=APIResponse,
    messages=[
        {
            "role": "user",
            "content": "Write an API response: request req_2abc3def has an invalid email.",
        }
    ],
)

print(response.parsed_output)
```

The last line prints the structured result.